`anthropic_version` is a field that the developer writes into the request body when calling Amazon Bedrock's `InvokeModel` API for Claude through an AWS SDK such as Boto3. Because the developer supplies the value, the Anthropic SDK's new default of API version `2026-10-21` plays no part in those requests. That default is the one that Claude models numbered 4.6 or lower do not support on Bedrock.